**Worked example: Arnab Bose reviews a briefing document with an AI teammate**

Anthropic's September 2026 article on Asana describes one task that shows how the company's AI agents, called AI teammates, work in view of human colleagues.

**The request.** Asana's communications team asked Arnab Bose, the company's Chief Product Officer, to review a briefing document for a speaking engagement.

**The instruction.** Bose @-mentioned an agent on the task and asked it to also factor in his talk track from an earlier talk. The message was brief for two reasons: he had used that agent many times, and the material he referenced was already in the Work Graph, Asana's model of tasks, projects, goals, and conversations.

**The second participant.** A colleague on the communications team could see both his request and the agent's response, and could go back and forth with the agent at the same time.

**Why the exchange was visible.** When Asana started building agents, it placed them in the Work Graph instead of adding new context structures for AI. Agents have defined roles, receive task assignments, read and write messages, and appear in activity feeds next to humans, with extra safeguards on what they can access and share. Once a task is assigned to an AI teammate, everyone can see that an agent is doing it. The agent posts its activity, including its research plan and the steps it took, and anyone with access to the task can read, comment, and steer it.

**A limit on Bose's role.** Using an agent is separate from training it, and Bose called that split intentional. The communications team owns Asana's voice and tone, so it would edit and administer an agent that writes; Bose could draft with that agent without being able to modify its behavior.